**Customer-managed encryption keys in Claude have no undo**

A customer-managed encryption key (CMEK) stays in place once it is applied. On Claude Platform, the point of no return is attaching the key to a workspace. On Claude Enterprise, it is adding the key to the organization. From then on, the key can be neither removed nor replaced. Deleting it has a lasting cost, because Anthropic has no way to recover the data that the key protects.